**The `tunnel-tls` update pipeline for Helm installs**

The `tunnel-tls` Secret, which `serverCertSecret` names, is how a Helm install of a Claude Enterprise MCP tunnel gets a renewed server certificate that you issued. Update it from the directory containing the new `tls.crt` and `tls.key`:

```bash
kubectl -n mcp-tunnel create secret generic tunnel-tls \
  --from-file=tls.crt --from-file=tls.key --dry-run=client -o yaml |
  kubectl -n mcp-tunnel patch secret tunnel-tls --patch-file /dev/stdin
```

The first command's output is piped into the second as the patch. An install with another install name uses that name in place of `mcp-tunnel`.